**When does the fixed lever order apply?**

Telling an eval loop not to exceed a budget merely limits the loop's own spending. Asking it to make a Claude app cheaper changes how it searches. It then checks caching health and audits the prompt, walks a model × effort staircase, climbs the prompt with the model frozen, re-probes down-left, and finishes with a registered joint confirm. Adoption gates are registered in advance, and the stopping rules are specific to cost. This narrowed form of `/claude-api hillclimb` is the cost hillclimb, used when reducing cost is the stated goal.